**Template: asking an app owner to approve eval inputs for a Claude app**

An eval runs a Claude-powered app on a set of inputs and grades the outputs. Work on it pauses once the inputs are chosen, until the app's owner has looked at them and said yes. The message below requests that approval; the figures are placeholders.

> I've loaded 42 proposed inputs into the notebook you already use for reading transcripts. All 42 are there in full. Of these, 30 are order questions, 9 are refund requests and 3 are complaints.
>
> Please skim them and tell me:
> 1. Do they represent what the app really sees?
> 2. Which obvious cases are missing?
> 3. Which cases here don't matter?
>
> All of them come from production logs. Are you comfortable with this exact set being stored in the repository?

**Why it is built this way**

- *The notebook.* A viewer, notebook or markdown convention that the owner already uses beats a new format, because inputs placed in a familiar workflow get read.
- *All 42.* Approval rests on the actual cases. A summary cannot stand in for them.
- *The counts.* Remarks about the set are counts, named cases or measured scores. "Looks reasonable" is not an assessment.
- *The last question.* It belongs in the message whenever inputs came from production data.

**Handling the reply**

A plain yes lets you move on to grading. "Mostly, but…" does not: fix the reservation and show the set again. The owner's trust in the final score comes from this sign-off, and an eval that skips it will run and then be ignored.